`touch ~/sandbox-probe` and `curl --noproxy '*' https://example.com` are the test commands for Claude Code's Bash sandbox, and both fail when the sandbox works. On Linux and WSL2 the `touch` command reports `Read-only file system`, while on macOS it reports `Operation not permitted`. The `curl` command ends with `Could not resolve host`. Claude is the one that receives the error text, so ask it what each error says. Run the test in the Manual permission mode from a project folder other than your home folder, and decline any unsandboxed retry.